Schema validation in the Claude apps gateway runs at boot on every `code` or `cli` document, the blocks that carry a policy's Claude Code settings. Each one is checked against the CLI's settings schema. An unrecognized top-level key fails boot, and the error lists every offending key. Some parts of the schema are deliberately open and accept arbitrary values, since newer clients may recognize entries the gateway's schema doesn't. They include `env`, `pluginConfigs`, and keys nested under `permissions`.